**Q: What's the fastest way to get my own agent running as a breakout in anthropics/agent-sdk-workshop? I only have a few minutes.**

The quick start takes about 5 minutes and has four steps:

```bash
cp -r extend/_template 02-breakouts/my-agent
# Edit 02-breakouts/my-agent/config.py — pick tools, write a prompt
# Drop some JSON in 02-breakouts/my-agent/data/
./workshop breakout my-agent
```

First, the `cp -r` command copies the starter template into a new breakout folder named `my-agent`. Next, you edit `config.py` in that folder to pick tools and write a prompt. Then you put some JSON in its `data/` folder. Finally, `./workshop breakout my-agent` runs the new breakout. The recipe `extend/add-a-breakout.md` has the detailed version of this Agent SDK workshop procedure.